**Is `else` enough to catch failed batch items?**

*Code review question. Our C# handler for Claude message batch results treats anything that isn't a success as an error. Is a result really just one or the other?*

No, there are four outcomes. In the Anthropic C# SDK, each item from `ResultsStreaming` has a `Result`, and you inspect `item.Result` with one method per outcome: `TryPickSucceeded`, `TryPickErrored`, `TryPickCanceled` and `TryPickExpired`. A bare `else` lumps canceled and expired requests in with errored ones.

```csharp
if (item.Result.TryPickSucceeded(out var ok))
{
    Console.WriteLine($"{item.CustomID}: succeeded");
}
else if (item.Result.TryPickErrored(out var failed))
{
    Console.WriteLine($"{item.CustomID}: errored");
}
```

This code handles the first two outcomes. To tell the other two apart, extend the chain with branches for `TryPickCanceled` and `TryPickExpired`.